**Test plan: an HTTP client that sets beta headers for Managed Agents memory**

This plan covers a hand-written client that chooses beta headers explicitly when it calls Claude Managed Agents. Memory stores, the beta feature that persists an agent's text documents across sessions, involve two header values: `agent-memory-2026-07-22` and `managed-agents-2026-04-01`.

| Case | Platform | Call | Expected header |
|---|---|---|---|
| 1 | Claude API | Create a memory store | `agent-memory-2026-07-22` alone |
| 2 | Claude Platform on AWS | Create a memory | `agent-memory-2026-07-22` alone |
| 3 | Claude Models on Google Cloud (Anthropic managed) | Create a memory store | `agent-memory-2026-07-22` alone |
| 4 | Claude API | Create a session with a store attached | `managed-agents-2026-04-01` |
| 5 | Amazon Bedrock | Any memory store request | `managed-agents-2026-04-01` alone |

**Cases 1 to 3.** The memory value replaces `managed-agents-2026-04-01` and is never added beside it. A negative test can send both on one memory store call and expect a `400` error on each of these three platforms.

**Case 4.** This row guards against over-correction. Attaching a store happens through a session endpoint, so the request keeps the session header even though it names a memory store.

**Case 5.** The assertion is that `agent-memory-2026-07-22` never goes out on Amazon Bedrock. The agent there reaches a store through service-run memory tools, with no directory mounted in the sandbox, and setup follows AWS's documentation.

**Listing check.** On the Claude API, call `GET /v1/memory_stores/{memory_store_id}/memories` once under each header, in separate requests against an unchanged store. The results should match. The order is stable and defined by the server, and `path_prefix` and `depth` apply the same way under either value.